To learn which Sisense Pulses fired, the reason they did and the underlying data, a user can ask Claude rather than look elsewhere. Triggering a Pulse on demand has a real effect, because its notifications go out should it fire during that run. Pulse checking is one of the listed capabilities of Sisense MCP, the connector that links Claude to Sisense analytics.